**Q: I maintain an open source project and figured a written context layer for Claude matters mostly to companies with big teams. Fair?**

Anthropic's article on Brendan MacLean's work with Claude Code on Skyline, the MacCoss Lab's open source protein analysis software, argues otherwise: building and maintaining a context layer carries particular weight for open source projects. A context layer is the recorded project knowledge, such as documentation and skills, that Claude draws on. The article gives three reasons. Open source projects have no onboarding budget, they have no institutional memory beyond what gets written down, and there is no guarantee that any contributor will still be around next year.